**First time in our EFS bucket. There's a folder with a long ID for a name. What is it, and was my team given rights to it during setup?**

It's most likely the folder named after your Anthropic organization ID, so compare the name with that ID. In a Cloud Storage bucket used for Enterprise Frontier Safeguards (EFS, in beta), that folder holds the Safety Case files, at paths such as:

```
<organization ID>/review-cases/<id>.json
<organization ID>/review-responses/<case_id>.json
```

Setup didn't give your team rights to them. The setup file doesn't include the access that your team needs to review Safety Cases or respond to them, so you grant it yourself in Google Cloud IAM. Under EFS, Anthropic Human Review is always off, and reviewing these cases is your team's job.